# Worked example: moving a team to Sonnet 5.5 in Claude Code and the Agent SDK

A team uses Claude Code on the stable release channel with an Opus 4.8 advisor model, and it also runs a service built on the TypeScript Agent SDK. It wants Sonnet 5.5 as the main model in both places.

**The CLI.** Sonnet 5.5 needs Claude Code v2.1.284 or later. A developer runs `claude update`, restarts, and still gets `"thinking.type.enabled" is not supported for this model`. The channel explains it: stable updates go no further than the newest stable release, which can trail a model's minimum. The developer changes to the latest channel and updates once more.

**The service.** When an Agent SDK application hits that error, the thing to upgrade is the SDK package. Sonnet 5.5 calls for TypeScript SDK v0.3.284 or later. The TypeScript floors for other models are v0.3.280 for Opus 5.5, v0.3.219 for Opus 5, v0.3.197 for Sonnet 5, and v0.3.154 for Opus 4.8. In the Python SDK, Opus 4.8 needs v0.2.88 or later.

**The advisor.** On v2.1.287 or later, Opus 4.8 ranks below Sonnet 5.5, so Claude Code no longer attaches it to the main model's requests. The team has three options:

- Select an advisor that ranks higher.
- Use a lower-ranked main model.
- Keep Opus 4.8 selected, so that subagents running on a model it can advise continue to use it, possibly at the cost of more tokens.